**Design note: when web tool restrictions surface in Claude Managed Agents**

An application that enables `web_search` or `web_fetch` from `agent_toolset_20260401` meets its domain filters, the `allowed_domains` or `blocked_domains` list on a tool's `configs` entry, at two different moments.

**At configuration time**, a list that breaks the domain rules is refused with HTTP 400 and the error type `invalid_request_error`. The check covers agent create and agent update. It also covers session create and session update whenever the request supplies `tools`. Messages point at the offending item by list name and an index counted from zero, as in `allowed_domains.0: IP addresses are not supported...`, where `0` means the first domain.

**At run time**, a valid list shapes what the agent sees. A fetch outside the list comes back to the agent as an error result, which the application can spot as `is_error: true` on `agent.tool_result` with `url_not_allowed` in the content. Search offers no such signal, since out-of-list results are simply omitted.

**Who edits what.** People working in the Claude Console can manage allow lists and block lists for the web tools from the agent form. Changing `user_location` (the approximate location for search) or `max_content_tokens` (the cap on fetched text) takes the agent's Raw view.

**Why filters live on the tool.** A design that relies on the environment alone has a gap: self-hosted environments and `unrestricted` networking leave both tools unlimited. A filter on the `configs` entry holds in any environment, so it is the place to state which hosts each tool may reach.